**`timeout=REQUEST_TIMEOUT_SECONDS` and error strings: two containment layers**

`timeout=REQUEST_TIMEOUT_SECONDS` is passed on every subagent API call in Anthropic's Python orchestration mode example for the Claude API, with the constant set to 600. It bounds one request, so a dropped connection degrades that subagent and does not stall the run. A second layer sits in the fan-out, where `run_one` catches `Exception` and returns an error string for the broken subagent instead of ending the run.

```python
with client.messages.stream(
    model=model,
    max_tokens=64000,
    system=subagent_system,
    output_config={"effort": EFFORT},
    tools=[BASH_TOOL, REPORT_TOOL],
    messages=messages,
    timeout=REQUEST_TIMEOUT_SECONDS,
) as stream:
    response = stream.get_final_message()
```